On a car-rental booking site, changing the pickup date reloads the list of vehicles. A trip-planning agent built on `claude-opus-5-5` then asks to click a button it saw a moment ago, and the developer's browser code can no longer find it.

In the Claude API's browser use tool (`browser_toolset_20260801`), Claude can target page elements by references such as `ref_3`. When a reference is stale or unknown, the application answers the call with an error result that names the reference and says how to recover:

```json
{
  "type": "tool_result",
  "tool_use_id": "toolu_01D7FLrfh4GYq7yT1ULFeyMV",
  "toolset_name": "browser",
  "is_error": true,
  "content": "Error: ref_3 is stale or not found on the current page. Re-read the page to get fresh references."
}
```

No `browser_state` block accompanies it. References are best-effort: highly dynamic pages, including virtualized lists and pages that re-render on scroll, might not expose stable ones.